A long prompt or a large conversation history doesn't raise the number shown next to the spinner in Claude Code, because material sent to the model isn't counted there. What moves it is output from the turn in progress: streamed text, tool calls, thinking, and anything produced by foreground subagents. The figure with this output-only scope is the spinner token count, displayed as in `Deciphering… (10m 27s · ↓ 5.5k tokens)`.